**Reading a generated PDF straight from the message text?**

*My plan was to have the `pdf` Agent Skill write an invoice, then grab the document out of the text Claude sends back. Is that how it works on the Messages API?*

No. Agent Skills are folders of instructions, scripts and resources that run through the code execution tool, and when one of them produces a document, the Claude Messages API response identifies it with a `file_id` attribute. That applies to Excel, PowerPoint, PDF and Word output alike. The ID only points to the invoice. To get the actual content you must call the Files API with that `file_id`, which in the Anthropic Python SDK looks like this:

```python
file_content = client.files.download(file_id=file_id)
```